`expires_in_seconds` is optional when uploading to the Claude Files API, and its presence or absence determines how long the file lasts. Left out, the file has no expiry and persists until it is deleted. Included, the file persists until it is deleted or until it expires. Deletion is thus available in both cases, and expiry is an additional endpoint that only exists when the upload asked for one. An expiry should not be treated as a guaranteed-deletion control.